**Telling active and archived project tag keys apart**

In a list of project tag keys from the Claude Admin API, an active key shows `null` where an archived key shows the moment it was archived, as an RFC 3339 datetime. That field on the `BetaProjectTagKey` object is `archived_at`. The time a key was made uses the same RFC 3339 format and is found in `created_at`. Both fields come from the Admin API for project tags, a beta offered to eligible Claude Enterprise organizations.